For months, a real estate firm's listing agent held price changes for a broker's approval. Then the backend team reorganized the services behind their gateway, and the agent's configuration, untouched, needed another look.

The agent uses Claude Managed Agents on Amazon Bedrock (beta), with MCP tools from an AgentCore Gateway. The gateway names each tool `<target>___<tool>`, where a target is what sits behind the gateway, such as an AWS Lambda function or an MCP server. Per-tool entries in the MCP toolset's `configs` apply only on an exact name match, and a mismatch raises no error, so a tool whose name changed follows the toolset's `default_config`.

Whenever the gateway's targets or tools change, the developer checks the names in `configs` against the gateway's tool list again. Any entry that no longer matches gets the tool's current exact name.